**My agent has to install packages and reach an MCP server, but I'd like networking kept limited. How is that written for a Claude Managed Agents environment?**

Both are flags on the `networking` object inside the environment's `config`. A cloud environment pairs `type: "cloud"` with that object, and the whole config goes to `client.beta.environments.create` along with a `name`. In TypeScript:

```typescript
const environment = await client.beta.environments.create({
  name: "my-dev-env",
  config: {
    type: "cloud",
    networking: { type: "limited", allow_package_managers: true, allow_mcp_servers: true },
  },
});
```

`type: "limited"` selects limited networking, `allow_package_managers: true` permits package managers, and `allow_mcp_servers: true` permits MCP servers. There are two `type` fields at different levels: the outer one is the kind of environment and the inner one is the networking mode. In production, run this call during setup, or define the environment in a file synced with `ant apply`.